**How reviewers get test access to a connector**

Test credentials stay out of the Claude Connectors Directory developer portal. Should a listing reach Verified review, the request for access comes from a reviewer by email. The portal needs a confirmation from the author that each of the server's tools has been run personally, with MCP Inspector or by adding the server to Claude as a custom connector. The author gives that confirmation in step eight, Test & launch.